**Prompt cache pre-warming on the Claude Messages API: when to send it**

Cache pre-warming loads a shared prompt prefix, such as a system prompt, into the prompt cache before any user asks a question. The typical pattern has two steps. The application makes a pre-warm request (a Messages API call with `max_tokens: 0`) when it starts up, or on a scheduled interval. Real user requests go out after that pre-warm request completes, and they find the system-prompt prefix already cached.